Say a developer adds a hostname to `allowed_hosts` on a Claude Managed Agents (beta) environment because an agent in an existing session cannot reach that host. The existing session will not see the change, since it retains the config it started with. Only new containers use the updated version. This rule governs every environment update made with `POST /v1/environments/{id}`.